On update, `injection_location` merges field by field. This object on a Claude Managed Agents (beta) `environment_variable` vault credential holds the booleans `header` and `body`, which say where in an outbound request the real secret is substituted for its placeholder. An update carrying `{"body": false}` turns off body substitution and keeps `header` at its current value. Creation works differently: there, a field omitted from a provided object defaults to `false`.